# How to Check SharedArrayBuffer Support in a Zoom Meeting SDK Web App

These steps follow the "Web: SharedArrayBuffer and Gallery View" reference in the partner-built Zoom plugin for Claude. They apply when a Zoom Meeting SDK Web app has trouble with gallery view or performance, and they test for cross-origin isolation, the browser state that features built on SharedArrayBuffer (SAB) depend on.

**1. Establish the setup.** The reference starts with three questions. Is the app using Client View (CDN) or Component View (npm)? Is it served over HTTPS? Does the browser report `crossOriginIsolated === true`?

**2. Read the value in the browser.** Open the DevTools console on the app and evaluate:

```js
window.crossOriginIsolated
```

For SAB-dependent features, the result should be `true`.

**3. Serve the required headers.** If the result is not `true`, begin with the first fix that the reference lists: serve the app with the required COOP/COEP headers. These headers are what allow `crossOriginIsolated` to become true.

**4. Inspect every relevant response.** Finding the headers on the HTML page does not complete the check. The debug checklist asks for confirmation that the required headers are present on **all** relevant responses, and it names three kinds:

- HTML
- JS
- WASM

**5. Test again.** After changing the headers, reload the app and evaluate `window.crossOriginIsolated` in the console once more to see whether it now returns `true`.